**Curious about abuse: what if a bad MCP server sends a gigantic `ttlMs` so my client never refreshes its tool list?**

SEP-2549 ("TTL for List Results", a Model Context Protocol proposal created 2026-04-09) names this risk. A misconfigured or malicious server could set an excessively long `ttlMs`, the freshness time in milliseconds on results like `tools/list`, and cause clients to cache stale data longer than desired. The proposal rates the risk as minimal because the TTL is a hint: your client can ignore it or re-fetch when it suspects a change, for example after a tool call returns an unexpected error about invalid parameters. It also says clients should be designed to handle unexpected TTL values gracefully. As a Final SEP it is a historical record; the current specification is authoritative.